Before an application can hand a local Model Context Protocol (MCP) server's tools, prompts or resources to the beta MCP helpers in the Anthropic TypeScript SDK, it has to connect to that server. The connected object is an MCP `Client`, and the link to the `mcp-server` command is a `StdioClientTransport`. Each class has its own import path:

```typescript
import { Client } from "@modelcontextprotocol/sdk/client/index.js";
import { StdioClientTransport } from "@modelcontextprotocol/sdk/client/stdio.js";

const transport = new StdioClientTransport({ command: "mcp-server", args: [] });
const mcpClient = new Client({ name: "my-client", version: "1.0.0" });
await mcpClient.connect(transport);
```